After turning on caching for a customer-support bot, a machine-learning engineer at a furniture retailer wants to see what the company pays to write to the cache, read from it and process uncached input. His daily totals hide that split.

His existing job uses the Claude API's legacy Get Cost Report endpoint, `GET /v1/organizations/cost_report`. With `group_by[]=description` in the request, token cost items carry a `token_type` field with one of five values:

- `"cache_creation.ephemeral_1h_input_tokens"`
- `"cache_creation.ephemeral_5m_input_tokens"`
- `"cache_read_input_tokens"`
- `"output_tokens"`
- `"uncached_input_tokens"`

Summing `amount` per value gives him cache creation, cache reads, output and uncached input as separate lines. The field is `null` when the request doesn't group by description and for non-token costs, so those rows need their own category. For new integrations, the endpoint to use is `GET /v1/organizations/analytics/cost`.